**Can I pin Claude Haiku 5.5 to a single Google Cloud region?**

No. Regional endpoints on Claude Models on Google Cloud (Google managed) serve only Claude Sonnet 4.6 and earlier models. For a newer model such as Claude Haiku 5.5 (`claude-haiku-5-5`), use the global endpoint (`"global"`) or a multi-region endpoint (`"us"` or `"eu"`).

For the models they do serve, regional endpoints send requests only to the region you name. The region value is something like `"us-east5"` or `"europe-west1"`, and the host follows the pattern `{region}-aiplatform.googleapis.com`. This type is intended for single-region data residency or strict compliance mandates. Regions differ in which Claude models they offer, so search "Claude" in Model Garden before choosing one.